Where does the `break` statement go after migration? On the Messages API, Python code inspects each response for a stop reason. With Claude Managed Agents (beta), the code watches a stream of session events and leaves the loop once the agent has no work left, which is reported as `session.status_idle`. In this comparison, `response` is the result of `client.messages.create()` and `stream` is the open session event stream.

```python
# Before, inside the Messages API loop
if response.stop_reason == "end_turn":
    break

# After, with Claude Managed Agents
for event in stream:
    if event.type == "session.status_idle":
        break
```